**Quality expectations for MCP prompts**

Model Context Protocol (MCP) prompts, the sets of user and assistant messages that a server defines for clients to use, should meet three standards. They should be high-quality, they should be well-tested, and they should be relevant to the purpose of the MCP server that defines them. In line with this, the prompt workflow starts with writing and evaluating the prompt, before it is defined in the server.